Sign-off on deploying an AI system stays with a person, and the technical remedy for each identified risk stays with engineers. Claude's part in between is to write the AI impact assessment and set out which risks require mitigation, without granting approval or designing the controls. That division of responsibility is written into aia-generation, a skill of the ai-governance-legal plugin in Anthropic's claude-for-legal repository.